**Docker says `bind source path does not exist` on our Compose-based MCP tunnel for Claude Enterprise, and I'm also dealing with an expired server cert. Related? Which do I handle first?**

Handle the Docker message first. On a Docker Compose install of an MCP tunnel, `bind source path does not exist` is something Docker can report when all of `data/` has been lost. Look in the install's deployment directory to see whether that's what happened.

If all of `data/` is gone, create the data directory again before you start on the expired or unrenewed certificate. After that, continue with the renewal that fits your install: the setup component's steps on the first host, your own renewal if you issue the certificate, or a copy from the first host for an added host.